`sdk->getSessionInfo()` gives a Zoom Video SDK app for Windows its `IZoomVideoSDKSession`, but it returns `nullptr` before the session is joined. For that reason the Zoom plugin in Anthropic's knowledge-work-plugins repository says to wait for the `onSessionJoin` callback. Inside that callback both the session and the local user from `session->getMyself()` are valid.

```cpp
// CORRECT - wait for onSessionJoin callback
void onSessionJoin() {
    IZoomVideoSDKSession* session = sdk->getSessionInfo();  // Valid
    IZoomVideoSDKUser* myself = session->getMyself();       // Valid
}
```